**If we exempt the tunnel client from TLS inspection, do Tenant Restrictions still cover it?**

*We use them on our network and I assumed they'd apply to everything going to Anthropic.*

They don't cover the exempt connections, which carry no Tenant Restrictions header. That is one of two costs of the "exempt the tunnel client" choice for a Claude Enterprise MCP tunnel; the other is that two hostnames need an exemption on the forward proxy.

In return, the connect token stays hidden from the TLS-intercepting proxy. All it sees are the setup component's requests and the setup token. Pick this option when hiding the connect token is your goal.